Nadia, a bookkeeper by trade, is careful with her own household records too. She wonders whether linking Claude to PocketSmith would let it add or remove entries, or only look at them.

With PocketSmith Complete Access, the connector in the Claude marketplace, data can be modified. Its listed tools include a create and delete pair for six kinds of record:

- `create_account`, `delete_account`
- `create_attachment`, `delete_attachment`
- `create_category`, `delete_category`
- `create_event`, `delete_event`
- `create_institution`, `delete_institution`
- `create_transaction`, `delete_transaction`

Three more tools that change data are listed: `create_category_rule`, `assign_transaction_attachment` and `delete_forecast_cache`. This matches PocketSmith's description of the connector as giving Claude full secure access. If Nadia doesn't want Claude ever to modify her data, PocketSmith says a read-only version of the connector is also available.